An apartment-maintenance app sorts repair tickets with workers launched by an agent-written program. In the debug view, each worker's first message has a blank sender name, and a teammate suggests splitting that message's text to recover the ticket number.

Both points have an answer in Claude Managed Agents (beta). During a workflow run, the server executes a workflow, a program that the primary thread's agent writes. The first `agent.thread_message_received` on each of the run's session threads is the prompt that this workflow wrote. Its `from_session_thread_id` holds the primary thread's ID, and the API leaves `from_agent_name` unset. The blank name is expected, and the view can fall back to a label such as "workflow prompt."

Splitting the text is the part to drop. The API makes no guarantee about the prompt's wording, so code should not parse it.